Homebrewers using a beer-recipe helper want answers from two hop growers' websites. The developer has been typing the growers' names into every prompt, hoping searches will land there. His agent runs in Claude Managed Agents (beta), in a cloud environment with `limited` networking, the mode that confines the sandbox to listed hosts.

Two lists do the job together. The first is the environment's `allowed_hosts`, which under `limited` networking also applies to the `web_search` and `web_fetch` tools; both growers' sites belong in it. The second is `allowed_domains` on the `web_search` tool. Putting the same sites there too makes `web_search` search those sites.

The SDK spellings of the second setting differ: `allowedDomains` in Java and PHP, `AllowedDomains` in C# and Go. He should keep in mind that a host in `allowed_hosts` becomes reachable from code in the sandbox, not only from the web tools.